**Q: What should I have ready before starting an expansion plan with the international-expansion skill in Anthropic's employment-legal plugin?**

Step 1 of the skill has Claude ask all intake questions in a single block and wait for responses before proceeding. The questions fall into three groups.

On the expansion, it asks for the country, the roles, the number of hires planned in the next 12 months and when the first person must start. On current state, it asks whether you have a legal entity there, have used or are considering an EOR (employer of record) provider, have looped in tax or finance, and have outside employment counsel in that country. On strategic context, it asks whether this is a long-term commitment or a market test, and which executive sponsor is making the structure decision.